**Reusing the billing token for usage reports is a mistake**

A developer on Linked billing (Claude Platform OAuth, a Beta Service) may reach for the token already in the back end, the one issued to the app's operator service account through Workload Identity Federation. Its default scope is `workspace:developer`, which is not the `org:admin` scope that an OAuth token would carry for usage reporting. Calls to the Usage and Cost Analytics API should go out under a different identity: an OAuth access token scoped `org:admin`, an Admin API key, or another Admin API credential.